A publisher on Claude Enterprise is drafting a house style prompt and wants to start from what editors already tell Claude about tone and format. Asking each person to paste their settings into a form has produced few replies.

The Compliance API returns that text directly. Announced in beta for Claude Enterprise organizations on October 15, 2026, the endpoint gives what each member saved as **Instructions for Claude** in claude.ai and as **Global instructions** in Cowork:

```
GET /v1/compliance/organizations/{org_uuid}/user_preferences
```

An existing Compliance Access Key works, with the `read:compliance_user_data` scope. An empty result is not always literal: from January 5, 2027, the endpoint withheld instructions for some members who were part of a domain claim or started moving personal account data into an organization, and they appear to have none.